An error for a request blocked by an organization's Inference hooks policy may or may not end with an appended message. Text appears only while the deny message is turned on, and it is either the administrator's message or, when no message was configured, the built-in default. An empty administrator message results in nothing being appended even while the option is on. The on or off state after each configuration change is reported by `deny_message_enabled`, a field of the `inference_hooks_config_updated` activity listed by `GET /v1/compliance/activities` in the Claude Compliance API.